Two weeks ago a finance lead had Claude pull revenue figures from a connected tool into a Claude Doc. Today a regional manager points out that the totals in the doc no longer match the latest sales.

This is how a Claude Doc works: it shows the numbers as they were when Claude pulled them. To refresh them, she asks Claude again for the latest.

For numbers that stay current, a different kind of artifact fits. She should ask for a dashboard or a custom artifact that reads from her connected tools, for example "Build a dashboard of this quarter's revenue by region from [the tool]." Claude Data for dashboards and connecting an artifact to tools are available on paid plans (Pro, Max, Ultra, Team and Enterprise).